A support engineer at a language-learning company keeps getting reports of blurry Zoom video and wants the web app itself to warn when the browser can't deliver HD.

The feature to test is SharedArrayBuffer, which Zoom's web SDKs require for sending 720p. The HD video resolution guide in the partner-built Zoom plugin for Claude (anthropics/knowledge-work-plugins repository) checks two conditions in order:

```javascript
function checkSABSupport() {
  if (typeof SharedArrayBuffer === 'undefined') {
    console.warn('SharedArrayBuffer not available - HD features limited');
    return false;
  }

  if (!crossOriginIsolated) {
    console.warn('Not cross-origin isolated - SAB may not work');
    return false;
  }

  return true;
}
```

When the type is `'undefined'`, HD features are limited. When `crossOriginIsolated` is false, SharedArrayBuffer may not work. The function returns `true` only if both tests pass.